**Worked Example: One Planning Meeting in Minutes Conversation Memory**

Suppose Dana uses Minutes Conversation Memory, a local recording and recall plugin from the Claude marketplace, on a Mac running macOS 26. Here is how one planning meeting moves through the features that the plugin's listing describes.

**During the meeting.** Dana runs a live session. Transcription happens on her Mac through sealed local whisper.cpp. Had she kept a preference for Parakeet or Apple Speech, it would resolve to Whisper for now, until those helpers support secure byte transport.

**When she stops.** Ending the live session promotes it into a diarized, summarized meeting. Diarization separates the transcript by speaker. Because her system meets the macOS 26+ condition, she has the option of on-device summarization with Apple Foundation Models.

**The resulting file.** Structured plain markdown appears in `~/meetings/`, with speaker labels, action items, decisions and consent provenance, which Minutes records in every file. Agents must respect its sensitivity gating.

**After an edit.** Dana corrects a few lines and re-runs the AI pass. The output is shown as a preview first, a backup is written when she applies it, and the merge preserves her edits. Edited memos can be re-run the same way.

**The follow-up.** She dictates a recap, and the words are typed straight at her cursor by the same local engine.

**Later recall.** From Claude Code she asks what was decided. Policy-aware local tools expose the markdown to that client, as they would to Claude Desktop, Codex, Gemini CLI, Cursor, OpenCode, Pi or another MCP-compatible client, without an API key or proprietary SDK.